`ToolSearchToolRegex20251119Param` and `ToolSearchToolBm25_20251119Param` are the Anthropic Go SDK's params for the regex and BM25 versions of the tool-search tool. Their `Type` field is a string enum that your code must set explicitly. This separates them from the SDK's other Anthropic-defined tool structs, which work as an empty `{}`. Each param has its own enum value, and the regex one looks like this:

```go
anthropic.ToolSearchToolRegex20251119Param{
    Type: anthropic.ToolSearchToolRegex20251119TypeToolSearchToolRegex20251119,
}
```

The BM25 param takes `anthropic.ToolSearchToolBm25_20251119TypeToolSearchToolBm25_20251119`.